A gym chain's internal tool has a free-text box where staff type a branch name to see that branch's Claude security control results. The tool drops the typed text into the request path, and nothing is ever found.

The Security posture endpoint of Claude Platform's Compliance API, `GET /v1/compliance/organizations/{organization_id}/security_posture`, accepts only one kind of value there. `organization_id` must be the `uuid` of a linked organization as returned by List organizations, for example `91012d09-e48b-438e-a489-1bebfd8fa6f9`. Any other value returns 404. A dropdown whose options carry those `uuid` values is a better fit than the text box.

Which options are usable depends on the Compliance Access Key behind the tool. A key for the parent organization can name any linked organization, so it suits a chain-wide dropdown. A key for a single organization can name only that organization.